Five teams at a vending-machine operator each need to display the restocking agent's saved note for a machine, and each works in a different language. One engineer compiles a cheat sheet.

The operation is retrieving a memory from a Claude Managed Agents memory store (beta), which returns the latest version with its full content. The method name depends on the SDK:

- Go: `client.Beta.MemoryStores.Memories.Get()`
- C#: `client.Beta.MemoryStores.Memories.Retrieve()`
- TypeScript: `client.beta.memoryStores.memories.retrieve()`
- Java: `client.beta().memoryStores().memories().retrieve()`
- PHP: `$client->beta->memoryStores->memories->retrieve()`

Go is the one to watch, because it says `Get()` while C#, with otherwise identical naming, says `Retrieve()`. For a quick check from a terminal, the command is `ant beta:memory-stores:memories retrieve`. All of them correspond to `GET /v1/memory_stores/{memory_store_id}/memories/{memory_id}`.